Copying the line that vectorizes stored care instructions, a developer at a dry-cleaning chain pastes it into the handler for customer questions. Before shipping, he asks whether a question should be labeled the same way as the stored text.

It should not. Voyage AI by MongoDB, the third-party provider in Claude Platform's embeddings guide, produces embeddings (vectors representing meaning), and for retrieval the `input_type` parameter tells the two roles apart. The texts being searched take `input_type="document"`, and the search question takes `input_type="query"`. With the `voyageai` Python package:

```python
import voyageai

vo = voyageai.Client()
documents = ["Silk needs gentle handling.", "Wool coats are steamed."]
query = "How do you treat silk?"

doc_embds = vo.embed(documents, model="voyage-4", input_type="document").embeddings
query_embd = vo.embed([query], model="voyage-4", input_type="query").embeddings[0]
```

The one question goes in as the single-item list `[query]`, and `.embeddings[0]` takes out its vector.